**Just edited `inference.provider` and restarted. Quickest way to confirm self-hosted Claude Managed Agents picked up the credential?**

Read the server log and look for a line like this one, shown for Amazon Bedrock:

```text
level=INFO msg="upstream credential resolved" provider=bedrock
```

It says that the server found a credential for the inference provider, the service that receives your model calls. The check stops there: the line doesn't prove that your account has a given model enabled. A missing model shows up as a `session.error` on the first turn that uses it. To confirm model access as well, run a turn with each model that your agents name.